**Worked Example: From Chatting to Delegating in Claude Cowork**

Priya produces a status summary for her department every week. Until now she has used Claude only for chat, asking a question and reading the reply. The Claude Academy course "Introduction to Claude Cowork" gave her a different frame, namely that Cowork reaches past chat and lets her delegate real work. The course asks learners to try one exercise in a given week, so she spreads her experiments out.

**Week one: a plugin.** Priya opens Customize → Plugins, the place where plugins are installed in Claude Cowork. Following the course's advice, she selects the plugin nearest to her role and installs it. For her test she uses the material for the summary that is due this week, because the recommendation is to run the plugin against this week's version of one's work.

**Week two: a schedule.** The summary is a recurring deliverable, meaning a piece of work that falls due repeatedly. Cowork allows a task to be scheduled, and scheduling is how a recurring deliverable gets put on a cadence. Priya schedules the summary as a task with a cadence that matches how often it is due.

**Week three: the next candidate.** With one deliverable delegated, she is unsure what to hand over next. She opens the Claude use-case library and filters it to Claude Cowork. The filtered library is a place to find ideas and inspiration on what to delegate, and she uses it to choose her next task.